**Q: I'm new to the TRES Finance plugin and trying to work out how income and expense accounts get chosen. Is there a standard way the ERP rules handle things like customer deposits or marketing spend?**

The tres-erp-rule-suggestions skill handles these in its behavioral layer, where income and expense rules are typically based on transaction tags. These rules carry no wallet conditions and apply across all wallets. Three of the patterns cover your examples:

- Deposit rules: tag=*PRODUCT* DEPOSIT → `income_account=<liability account>`
- Redemption rules: tag=*PRODUCT* REDEMPTION → `expense_account=<liability account>`
- Expense rules: tag=MARKETING/etc. → `expense_account=<expense account>`

A product's deposits and redemptions therefore both point at a liability account, through different fields, while a tag such as MARKETING points at an expense account.